Personal Finance in Claude reads a limited set of data for investments, loans, and cards: balances and credit limits. It doesn't read holdings, trades, rates, or terms. Plaid, the network that connects Claude to banks, may also ask on its own screens for consent to share investment, credit, and loan data, but that request doesn't widen what Claude reads today. The feature is in beta on Pro, Max, and Ultra plans in the US only.